In a DevOps chat tool, Claude launches a staging smoke test, says, "I'll deploy once you confirm," and stops talking. The developer's code only knows how to resume when Claude has explicitly asked to pause, and this time it hasn't.

This is the end-of-turn case in async tools on the Claude API (models that support them, custom tools only). The smoke test got a running result, and Claude's response had a `stop_reason` of `end_turn`, so no call to the wait tool exists to answer. The application waits on its own until a running call has a result, then sends it as a late result:

```json
{
  "role": "user",
  "content": [
    { "type": "tool_result", "tool_use_id": "toolu_01", "content": "Smoke test passed." }
  ]
}
```

Claude's next response can call tools or end the turn again. Although the message has the `user` role, it must not count as the user's approval of a risky call such as the deploy. That approval is enforced in the application's code.